**Checklist: moving a Python browser agent off its throwaway browser**

Work through these items before an agent built on the browser toolset (beta, Anthropic Python SDK) runs against a browser that matters. The driver is the class that operates the browser, and members are the actions that Claude can call on it.

1. **Confirm where the driver comes from.** Browser Use, Browserbase, Daytona, and E2B each publish drivers for the SDK toolsets, so writing your own is optional. The remaining code assumes `MyBrowser`, your own subclass of `BetaAbstractBrowserToolset20260801`.

2. **Write a URL policy.** The SDK has no URL check to run until you give it one. If a provider hosts the browser, read the guidance on remote and hosted browsers as well.

3. **Look at what the profile is signed in to.** Keep out every account whose data or actions you wouldn't hand to Claude.

4. **Set the members.** `configs` holds one entry per member, and it needs only those that you change. If `MyBrowser` implements `read_console`, this line enables it and disables `navigate`:

   ```python
   browser = MyBrowser(
       backend, configs={"read_console": {"enabled": True}, "navigate": {"enabled": False}}
   )
   ```

   Should Claude call `navigate` anyway, the SDK refuses the call and your driver code doesn't run.

5. **Search the class and its subclasses for `def execute`.** An override makes the SDK treat every member as implemented. Claude is then offered all the members that are on by default, whether or not the driver can serve them. Add an `{"enabled": False}` entry to `configs` for each one that the driver lacks, and do so before the driver is used.